**`mcp.setNotificationHandler` for permission requests**

`mcp.setNotificationHandler`, on a TypeScript MCP `Server` named `mcp`, takes a Zod schema and routes notifications by the `z.literal` on its `method` field. In a Claude Code channel with permission relay, the schema therefore validates the request and serves as the dispatch key:

```ts
import { z } from 'zod'

const PermissionRequestSchema = z.object({
  method: z.literal('notifications/claude/channel/permission_request'),
  params: z.object({
    request_id: z.string(),
    tool_name: z.string(),
    description: z.string(),
    input_preview: z.string(),
  }),
})

mcp.setNotificationHandler(PermissionRequestSchema, async ({ params }) => {
  // format and send the prompt
})
```

Channels are in research preview; Team and Enterprise organizations must explicitly enable them.